**Question:** Can my connector and my plugin be linked in the Claude directory? A colleague offered to submit one of them from his personal account while I do the other from our company org.

**Answer:** They can be linked through pairing, but your colleague's plan would miss the condition for it. In Anthropic's directory, you can pair an MCP connector listing (one remote MCP server) with a plugin bundle that references it when both are submitted from the same organization. Each listing belongs to the organization it's submitted from, so send both from the one that should own them long term, which here sounds like your company's. On a Team or Enterprise plan, an Owner can submit.